A grocery delivery startup submits 20,000 product description requests to Claude overnight. The developer's script can't tell when the work is done, so it waits a fixed two hours and hopes for the best.

The Message Batches API on Claude Platform, which processes many Messages requests asynchronously, reports progress on the batch itself. Every Message Batch carries a `processing_status` field that names its current stage. A newly created batch shows `in_progress`. The value becomes `ended` once every request in the batch has finished processing, and at that point results are ready.

The fix is to replace the timer with a check of this field, shown here with the Python SDK:

```python
message_batch = client.messages.batches.retrieve(MESSAGE_BATCH_ID)
if message_batch.processing_status == "ended":
    print("Results are ready")
```

While the value is still `in_progress`, some requests have not finished, and the script should check again later.